Four questions show whether a Claude Platform vendor offering zero data retention (ZDR) needs a different route. Does the vendor check and mark its customers itself? Then a separate eligibility process applies. Are its end users unable to direct or prompt the model? Does it use a cloud platform? Each of those has guidance to read first. Does a customer want Enterprise Frontier Safeguards too? That takes its own onboarding, "Onboard a customer who applies to Anthropic", while ZDR still goes through the end-customer application path.